`CMA_RISK_DETECTION__SERVE` is a line that can appear in the `.env` file of a Docker Compose deployment of self-hosted Claude Managed Agents. When present, it overrides the `serve` value under `risk_detection` in the settings file. To turn off risk detection (the review of agent sessions for risks) on the server, set `serve: false` in the settings file, delete the `.env` line, and follow the Docker Compose restart step.